**Running a subagent without CLAUDE.md files**

To run a custom or plugin subagent in Claude Code with no user, project or local CLAUDE.md files loaded, there is a dedicated option, available from version 2.1.271. Managed policy files continue to load even when it is used. The option is accepted in two places, the agent's frontmatter and the JSON given to `--agents`, and it is called `omitClaudeMd`.